Signing developers in with corporate single sign-on (SSO), enforcing policy from one central place, granting access by role, and attributing cost to individual users are four administrative needs in a Claude Code deployment. All four are covered by one self-hosted component for Claude Code on Amazon Bedrock, Google Cloud, or Microsoft Foundry, which is named the Claude apps gateway.